`Error: claude native binary not installed.` is what `claude` prints on macOS and Linux when an npm install of Claude Code left its placeholder script in place. The placeholder is meant to be replaced by the native binary, and it stays when the binary download or the postinstall step was skipped. Windows users don't see this message. There, `bin/claude.exe` is the same shell-script placeholder and not a real executable, so PowerShell and CMD say they can't run the file.